Calibrating user-facing updates on Claude Opus 4.8 is done in the prompt. These updates are the status messages the model gives the user during long agentic work, and their length or their contents may not match what your use case calls for. The remedy has two parts: state explicitly what an update should look like, and include examples of updates in the form you want.